Claude for iOS currently supports iOS version 18.0 and above. Versions of iOS earlier than 18.0 fall outside the supported range, and an unsupported iOS version is one of the reasons a user may be unable to find the app in the App Store.